**`process_tool_call(tool_name, tool_input)`**

`process_tool_call` is the dispatcher in the Python Claude Cookbook recipe "Using a calculator tool with Claude" (April 3, 2024). It receives the tool name and input that Claude requested and picks the function to run. When the name is `calculator`, it passes the `expression` value to `calculate`, the application's function that evaluates arithmetic. Claude only asks for the call; execution happens in the application.

```python
def process_tool_call(tool_name, tool_input):
    if tool_name == "calculator":
        return calculate(tool_input["expression"])
```